Global-MMLU extends MMLU, short for Massive Multitask Language Understanding, into a test set spanning 42 languages, and it supplies Anthropic's published multilingual numbers for Claude Fable 5.2, Claude Opus 5.6, Claude Sonnet 5.6 and Claude Haiku 5.5. The scores are zero-shot, meaning no examples were given in the prompt. All of them use adaptive thinking at the `max` effort level. Questions that safety classifiers blocked or that went unanswered are excluded, and that exclusion affects at most 1.7 percent of the questions for any score.